The Zoom plugin's `build-zoom-rest-api-app` skill in `anthropics/knowledge-work-plugins` singles out three topics as most critical for the Zoom REST API. API architecture is the foundation, covering base URLs and regional endpoints, `me` keyword rules, Meeting ID vs UUID double-encoding, ISO 8601 time formats (UTC vs local) and download URL authentication. Rate limiting is the most common production issue. The meeting lifecycle, meaning complete CRUD (create, read, update, delete) with webhook integration, is the most common task.